Helen has narrowed her family's summer trip down to three rentals, and now the small questions matter. Her father wants to know what each place provides, her sister asks about the rules a host sets, and Helen herself cares about where exactly each home sits.

For questions about one particular property, the Airbnb Search & Listings Desktop Extension for Claude goes beyond search results. Its listing in the Claude plugin marketplace says it gets detailed information about specific Airbnb properties, including amenities, policies, location details and highlights. Amenities speak to her father's question, policies to her sister's, and location details to her own, while highlights add what stands out about each place. She can request these details for each of her three candidates and set them side by side before the family votes.